A support lead has been pulled in to cover a rotation he has never worked, and he needs the situation in ten seconds without knowing the services or their history. The TL;DR section of the `oncall-handoff` report template, in Anthropic's claude-tag-oncall plugin, is written for a reader like him. It is two short sentences that someone with no context can follow. Between them they cover three things: whether anything is degraded right now, what is most likely to page the incoming oncall next, and the one open item that person must not drop. The template also says "No jokes here." Details on incidents, alerts and remaining work go in the sections that follow the TL;DR.